The tunnel client, named `tunnel-client` in a Claude Enterprise MCP tunnel deployment, has two destinations: `elm.relay.anthropic.com` and `maple.relay.anthropic.com`. It reaches both on port 443 over TCP while the stack is running, and these connections are long-lived. The client connects over WebSocket, and every call shares the connection instead of opening one of its own.